# Choosing how to make MCP Inspector load traffic realistic

Identical requests flatter a server that caches or dedupes, so a `--load` run in the MCP Inspector CLI with one fixed argument can make it look much faster than real traffic would. Choose by what needs to vary.

**One tool, generated values: placeholders.** Use `{{seq}}` for the call's start-order number (from `1`), `{{worker}}` for the worker index (from `0`), `{{uuid}}` for a fresh v4 UUID, or `{{rand:<min>-<max>}}` for an inclusive random integer.

**One tool, prepared argument sets: `--load-args-file <file>`.** The file is NDJSON with one JSON object on each line.

```bash
mcp-inspector --cli <server> --method tools/call --tool-name search \
  --load --load-args-file args.ndjson --load-duration 30
```

Calls take the rows in turn and cycle through them, or pick one at random with `--load-args-random`. Each row is merged over the `--tool-arg` and `--tool-args-json` arguments and wins on a shared key. This option works together with placeholders, including placeholders inside a row. An unreadable file or a line that isn't a JSON object exits `1` (`load_args_invalid`).

**Several kinds of request: `--load-scenario <file>`.** A scenario is a weighted mix of `tools/call`, `resources/read` and `prompts/get` steps over the same connections and bounds. It suits comparisons between runs, because smooth weighted round-robin makes the mix exact: weights of `7:2:1` start 7, 2 and 1 interleaved calls in every 10.

**Combinations that are refused.** A scenario takes the place of `--tool-name`, `--tool-arg`, `--tool-args-json` and `--tool-metadata`, so none of them may accompany it. `--load-args-file` is also excluded, since scenario steps carry their own `args`. Keep `--method tools/call` on a scenario command, because it selects the load mode.